**Q: I manage Claude Code for our team and set up an allowed-models list with exact matching. Now people report it dies on launch, complaining that a model "isn't listed". What did I do?**

Your managed `availableModels` list, with `availableModelsMatch` set to `"exact"`, leaves out the model that the Default option resolves to, and none of the listed models can serve as the default. Sessions that would start on Default exit at startup with a message like:

```text
Claude Code can't start: your organization allows only the models listed in "availableModels", and none of them can be used as the default model (claude-opus-5-5 isn't listed). Ask your administrator to update "availableModels".
```

Add a model your users can run to `availableModels` in the managed settings. Users can't work around it from their own settings files.